**Creating a Google Doc, Sheet, or Slides deck with Claude**

Claude creates a Google file when the user asks for a Google doc, Google sheet, or Google Slides deck by name, for example "make a Google Slides deck from these notes." Pasting a link to an existing Google file also directs Claude to work in Google. Asking for a document without mentioning Google leads Claude to create a file the user can download instead.